The `anthropic_beta_rbac_group` resource of the Anthropic Terraform provider has five read-only attributes: `id`, `created_at`, `updated_at`, `role_ids` and `source_type`. The `id` attribute is a String holding the ID of the RBAC (role-based access control) Group. Both `created_at` and `updated_at` are Strings in RFC 3339 timestamp format; the first records when the group was created and the second when it was last updated.